**Limiting history import to your own organization**

An admin moving users off Claude Enterprise may want each person to copy in only the company's claude.ai history. Claude Desktop on 3P (Claude Desktop running on a third-party provider such as Amazon Bedrock) can restrict import to sign-in only and to named organizations, which shuts out personal accounts, file imports, and imports of earlier sessions stored on the computer. The admin gets this behavior by putting the organization's ID in `allowedOrganizationUuids`. Any device running a release before 2.26454.0 disregards the list, so the restriction depends on that version or newer. The alternative is open import.